**Disabling a federation rule in one workspace with Terraform**

To turn a federation rule off in a single workspace without archiving the rule, the Anthropic Terraform provider has you destroy the matching `anthropic_federation_rule_workspace` resource. Check the rule first, because the outcome depends on it. If the rule remains enabled in the workspace after `terraform destroy`, look at `applies_to_all_workspaces`: when that setting is `true`, destroying the per-workspace resource doesn't disable the rule there.